**`MCP_PROTOCOL_NEGOTIATION=legacy` for stdio MCP servers**

`MCP_PROTOCOL_NEGOTIATION=legacy` opts out of a default that Claude Code 2.1.292 set on October 6, 2026. That version made local (stdio) Model Context Protocol (MCP) server connections negotiate protocol version 2026-07-28 on every install, including Bedrock, Vertex and Foundry. It also improved startup with stdio servers that ignore the newer protocol check: after one slow connect, such a server is remembered for 7 days and connected the older way without the wait.

```
MCP_PROTOCOL_NEGOTIATION=legacy
```